Workspace selection and OAuth setup are two of the steps a developer goes through when onboarding for a first QuickBooks API call. A tool list in the Claude marketplace has entries named for both topics, `Intuit_developer_workspace_read` and `Intuit_developer_oauth_details`, along with one named for connectivity, `Intuit_developer_connectivity_status`. These three tools are part of the Intuit Developer plugin, which can be added to Claude from claude.com.